Amara administers an internal coding agent for her team. One function of hers approves any change of model, and another is involved when the agent needs a new worktree. Both call a server that occasionally freezes, and she wants to know which way things fall when no answer comes.

Her functions are hook callbacks in the Claude Agent SDK, registered for `PreModelSwitch` and `WorktreeCreate`. Claude Code runs each under a timeout and cancels it when time runs out.

If the `PreModelSwitch` callback times out, Claude Code blocks the model switch, since a hook that doesn't answer hasn't approved it. That event's default timeout is 30 seconds. If the `WorktreeCreate` callback times out, worktree creation fails with an error. In neither case does the action go ahead. Amara can allow more time with a higher `timeout`, in seconds, on each `HookMatcher`.